A nightly job that summarizes warehouse shift reports ran for months and now stops on its first Claude API call with a 401. The request body hasn't changed.

Status 401 carries the error type `authentication_error`, which points to an issue with the credential. For an API key, examples are a key that is malformed, revoked or expired, so the developer should check the key the job sends and create a new one if needed.

The platform changes what to inspect. On Claude Platform on AWS, a 401 can also indicate a problem with the AWS credentials or with the SigV4 signature on the request. On Claude Models on Google Cloud (Anthropic managed), it can mean a problem with the Google Cloud credentials.

One 401 is unrelated to credentials: a message beginning `CORS requests are not allowed for this Organization` means a setting blocks requests sent directly from a browser.